# CMEK explained with a storage company and a locksmith

Picture a company that stores your boxes in lockers. Each locker key is sealed inside a small case, and only a locksmith you hired across town can seal or open those cases. Whenever the company needs to put something in a locker or take it out, it sends a case over. The locksmith's master tool stays in the shop, and the boxes stay in the warehouse.

Anthropic's customer-managed encryption keys (CMEK) follow this pattern, which is called envelope encryption:

| In the analogy | In CMEK |
|---|---|
| Boxes in the warehouse | Your data stored at Anthropic |
| Locker keys | Data keys, which encrypt and decrypt that data |
| The locksmith's shop | Your key management service (KMS) |
| The master tool | Your key |
| Sealing or opening a case | Wrapping or unwrapping a data key |

To write or read data, Anthropic asks your KMS to wrap or unwrap a data key. Data keys are what travel between Anthropic and your cloud. Your key never leaves the KMS, Anthropic holds no copy of it, and your data is never sent to the KMS.

The trip across town has a counterpart too. Every wrap or unwrap is a round trip to your KMS, so reading and writing stored data can take slightly longer.

An analogy says nothing about cryptographic standards. For those, including FIPS, Anthropic provides a CMEK whitepaper in its Trust Center at https://trust.anthropic.com/resources.